A firmware engineer at an e-bike maker knows that a fix to the coding agent's indentation note should apply only if nobody changed the note meanwhile. What she can't recall is how to shape the check, and her draft passes a bare hash string.

For a memory update in Claude Managed Agents (beta), the `precondition` argument is an object with two keys. `type` is set to `"content_sha256"`, and `content_sha256` holds the hash taken from the memory object that was read. In Python, with `mem` as that memory and `store` as its memory store:

```python
client.beta.memory_stores.memories.update(
    memory_id=mem.id,
    memory_store_id=store.id,
    content="CORRECTED: Always use 2-space indentation.",
    precondition={"type": "content_sha256", "content_sha256": mem.content_sha256},
)
```

The update goes through only while the stored hash matches. If it doesn't, re-read the memory and retry.